**AWS requests and key variables in the Claude Code sandbox**

Streaming, presigned and SigV4A AWS requests can either fail or pass through in Claude Code's Bash sandbox, and `sandbox.credentials.sigv4` is the key that decides which. If AWS keys are held in variables with custom names, `sandbox.credentials.awsPairs` ties those variables together as a single credential for re-signing. Put these keys in the user's settings or the organization's managed settings, since project and local settings files are outside their scope.